Hotel receptionists use a tablet that drafts a reply while the guest stands at the desk. The prototype runs on Claude Fable 5.2, and staff often start answering before the draft appears.

Comparative latency ratings point to another model. Claude Haiku 5.5 is rated Fastest and Claude Sonnet 5.6 Fast. Claude Opus 5.6 is Moderate, the same rating as Claude Fable 5.2, so moving to Opus 5.6 does not change the category. Haiku 5.5 and Sonnet 5.6 are the candidates to try.

These labels rank models relative to the current lineup and are not timings. Actual latency depends on prompt length, output length, and thinking effort. The developer has those levers too: send less hotel background, ask for shorter drafts, and lower the effort parameter that steers how much the model thinks.